**Q: In what order should we bring teams onto Claude Design?**

The recommended rollout has four phases:

1. **Design system setup:** 2–4 trusted designers and design leads create and validate the design system that keeps projects on brand, including product templates. Review generated output for brand consistency before proceeding.
2. **Design team onboarding:** the full design team builds familiarity and stress-tests the design system on real projects.
3. **Product and UX onboarding:** product managers, UX researchers, and adjacent functions join for faster prototyping.
4. **Broader organization:** access opens to the entire organization or specific departments.

On Enterprise plans, you can phase access using custom roles with the Design capability, found under Artifacts.